**Q: Should I keep my prompts to Claude super short to save usage?**

Concise is good, but a short prompt that's vague can backfire, because it may need clarification and that costs extra messages. To make your Claude usage limits go further, put clear, detailed instructions or questions in each message and include the context Claude needs to understand what you're after. Before you send, reread the prompt and check that it's clear and complete, which reduces the follow-ups you'd otherwise need. "Fix my email" invites questions back, while pasting the email and saying you want it shorter and friendlier for a client gives Claude enough to start.